The founder of a recipe-answering app gives away a no-cost plan to attract users, and every free question costs him money. He needs to know how another AI company gave non-paying users good answers without the expense undermining the business.

Anthropic's customer story about Perplexity, the conversational answer engine, describes one approach. Perplexity used Claude 3 Haiku in its free tier. The story called Claude 3 Haiku the fastest and most cost-effective model for its intelligence category. According to Anthropic's account, this choice let Perplexity offer free users a high-quality experience without affecting its financial sustainability. Paid users were handled differently, with a choice between Claude 3 Opus and Claude 3.5 Sonnet.